An organization can accept the risk on a security control, and while that acceptance is in effect the control counts as a pass in the Compliance API's Security posture results. To separate such entries from the other passes, filter on `status`: `failed_check_accepted_risk` marks automatic controls and `attested_accepted_risk` marks manual ones, and both are rated `passed`. Attestations affect failures as well. A control attested as Failed (`control_failed`), and a failing automatic check with a Completed attestation in effect, which the Security posture page shows as Passed, each carry the rating `failed`.